Getting Activity Feed access for a standalone Claude Console organization on the Claude API ends with a new Admin API key, but the key comes second. First, an organization admin has to enable the Compliance API, a change that applies right away. The control for doing so sits on the Compliance page at `platform.claude.com/data-controls/compliance` and is labeled **Compliance API**.